# Worked example: one session in the life of a Claude Code status line

Priya has a status line configured in Claude Code: the `command` in her `statusLine` setting points to `~/.claude/statusline.sh`, and the script's output fills a bar at the bottom of the interface. Here is what happens as she works.

1. **She resumes yesterday's session.** The script runs once, as it does at any session start, resumed or new. Later runs depend on update triggers.
2. **She switches permission modes several times in rapid succession.** Updates are debounced at 300ms, so rapid changes are batched and the script runs once after they stop.
3. **An assistant message triggers an update while the script is still busy.** Claude Code cancels the in-flight run.
4. **A permission prompt opens.** The status line hides for the moment. It does the same for the help menu and certain other UI interactions.
5. **She edits `statusline.sh` and saves it.** The new output appears when the next update trigger re-runs the script.
6. **She points `command` at a different script.** This change bypasses the debounce, and Claude Code runs the new command immediately.
7. **She steps away from the keyboard.** The data that the script last received included a warm prompt cache and a rate-limit window. Claude Code runs the script when the cache reaches its `expires_at` time, and also when the window reaches its `resets_at` time.